# Worked example: counting tokens in a threshold compaction response

A Claude Messages API request using threshold compaction (beta header `compact-2026-01-12`, edit type `compact_20260112`) reached its trigger, so the API summarized the older conversation before answering. The response reported this usage:

```json
{
  "usage": {
    "input_tokens": 23000,
    "output_tokens": 1000,
    "iterations": [
      {
        "type": "compaction",
        "input_tokens": 180000,
        "output_tokens": 3500
      },
      {
        "type": "message",
        "input_tokens": 23000,
        "output_tokens": 1000
      }
    ]
  }
}
```

**What ran?** Two sampling iterations ran. The first wrote the summary and the second produced the reply. The summary step is extra work that is billed and contributes to rate limits.

**What do the top-level numbers mean?** The 23,000 input and 1,000 output tokens add up only the non-compaction iterations. They equal the `message` entry here because it is the sole iteration of that kind.

**What was consumed and billed?** Add every entry in `iterations`. Input comes to 180,000 + 23,000 = 203,000 tokens, and output comes to 3,500 + 1,000 = 4,500 tokens.

**How large is the context now?** Read the last entry. Its counts reflect the effective context size after compaction, so the reply was produced from 23,000 input tokens instead of 180,000.

**What about the next request?** If it passes the `compaction` block back and triggers no new compaction, the response still has an `iterations` array, but without a `compaction` entry. Re-applying the block costs nothing extra for compaction, and the top-level fields are accurate for that request.

Requests with server tools such as web search can differ from this example. The trigger is checked as each sampling iteration begins, so a single request might compact several times, depending on the threshold and how much output is generated.